Claude asks for the weather in Paris and London in one assistant turn, and the application sends each city's result back as its own user message. On later turns of that Claude API conversation, multi-tool requests become less likely, because the split pattern "teaches" Claude to steer away from them. Had both `tool_result` blocks traveled in a single user message, the behavior would have been maintained. The cause is the formatting of tool results in the conversation history, the most common issue behind reduced parallel tool use.